**I assumed that when a new Claude product ships, we just switch it on for all our Claude Enterprise users at once. Is that the expected approach?**

Access is something you decide for each product. "Who gets it?" is one of three questions a Claude Enterprise administrator re-runs for every new Claude product, alongside "What does it carry?" and "Does it move risk?".

Answering it means replaying the access decision you made for your existing surfaces. Consider two things: which groups' daily work calls for the product, and in what phase of the rollout each group should receive it. In Claude Academy's worked example, the organization Pluto gave Claude Tag, the beta Slack surface on the Team and Enterprise plans, to the units whose work already runs in Slack threads.